When a stored memory fails an integrity check, the right response is to reject it and alert security teams rather than let potentially poisoned content proceed. For such checks to work, they are run each time memory is retrieved as well as at storage time, every element is tagged with its source and the conditions of its addition, and the hashes that reveal tampering are held in tamper-resistant logs separate from the memory itself. These recommendations come from the memory-protection phase of Anthropic's guide "Zero Trust for AI Agents."